**Q: My Managed Agents session stopped with `budget_reached`. I tried increasing the budget and that got rejected. Now what?**

Remove the budget if the increase was rejected because a model has no list price. In the Claude API's Managed Agents beta, the `budget_reached` stop reason on a `session.status_idle` event has two possible causes:

1. The session's tracked list cost reached its budget.
2. The session's usage includes a model with no list price, which the budget cannot measure.

The standard way to continue is to raise the budget. When raising it is rejected because of a model without a list price, removing the budget is the way to continue. This also means that `budget_reached` does not always indicate that the session spent its full amount.